Claude Sonnet 5.5 (`claude-sonnet-5-5`), Claude Haiku 5.5 (`claude-haiku-5-5`), Claude Opus 5 (`claude-opus-5`), and Claude Sonnet 5 (`claude-sonnet-5`) have thinking on by default. A Messages API request to any of these four that leaves out the `thinking` parameter runs with adaptive thinking, the mode in which the model determines when and how much to think. No explicit `thinking: {"type": "adaptive"}` is needed to get that behavior on them.